An absent value, an expired value, or a copying mistake can each keep an MCP tunnel on Claude Platform (research preview) from connecting. All three describe faults in one credential that cloudflared relies on for its outbound connection to the tunnel edge. That credential is `TUNNEL_TOKEN`. When a tunnel fails to come up, confirm that `TUNNEL_TOKEN` is set, is still valid, and matches the original value exactly.